`tunnel.connectTokenSecret` tells a Helm install of a Claude Enterprise MCP tunnel, by name, which Kubernetes Secret holds its connect token. After a leak, you set it to a new Secret that has a fresh token. Two actions are off limits from then on: entering the old name again, and rolling back to a revision that names the old Secret. The reason is the same for both, since that Secret still contains the leaked token.